Tool calls and conversation compaction are the moments at which several parts of one Claude marketplace plugin run. Before a tool call it is `PreToolUse`, after one `PostToolUse`, and after a failed one `PostToolUseFailure`. Compaction of a conversation is preceded by `PreCompact` and followed by `PostCompact`. These five, together with an entry named `PermissionDenied`, appear in the listing for Abo Fles.